**Isn't basic RAG always enough for searching legal documents with Claude?**

*I've built plenty of RAG pipelines and assumed the usual setup would cover our contract archive too.*

It won't always cover it. Retrieval-augmented generation (RAG), which retrieves relevant material and passes it to the model, is the usual way to search a document collection with an LLM such as Claude. A basic version can fall short in two situations: when the documents are large, and when retrieving precisely the right information is crucial. If your contract archive fits either description, consider summary indexed documents. In this advanced RAG approach, Claude summarizes each document concisely and then ranks the summaries by relevance to the query, using less context than traditional RAG methods.